To get a complete clinical trial protocol for a device or drug, all six steps numbered 0 through 5 have to run, one after another, to completion. The starting point depends on saved state: with no waypoint (progress) files present, Claude is told to begin at Step 0, and with waypoints present, to carry on from the last step that was completed. The clinical-trial-protocol skill in the anthropics/healthcare repository on GitHub names this path Full Protocol Mode, chosen as option 2.